A math coach sits down with a new teacher after a three-question check. They have a pile of student responses and want to know where to find the right answers and how to read the wrong ones.

Checks made with the `k12-check-for-understanding` skill, part of Anthropic's anthropics/k12-teacher-skills repository, come as two HTML files, and the one for this conversation is the teacher file, `cfu_[topic-slug]_teacher.html`. The topic slug in the name is a few lowercase hyphenated words, such as `equivalent-fractions`.

The skill lists what the teacher file contains: a meta block, focus and progression callouts, each item repeated in full, the correct answer, the interpretation guide and a what-to-look-for summary. Since every item appears there in full, the coach and teacher can read a question beside its answer without opening the student handout.